A pie chart with thirteen slivers is unreadable, so the front-end developer at an online chess school wants to fold the security outcomes into a few slices without deciding the grouping himself.

The grouping already exists in the Claude Compliance API. Each control in the Security posture results has a `status`, the reason for its result, and every status has exactly one `rating`:

- `passed`: `passed`, `matches_profile`, `exceeds_baseline`, `failed_check_accepted_risk`, `attested_completed`, `attested_accepted_risk`
- `failed`: `failed`, `review`
- `not_attested`: `not_attested`, `attestation_not_enabled`
- `descriptive`: `descriptive`, `not_applicable`, `not_evaluated`

That makes 13 listed statuses under four ratings. More values can be added, so a control with an unknown `status` is counted by its `rating`, and an unknown `rating` is read as not Passed.

```python
from collections import Counter

slices = Counter(c["rating"] for c in response["controls"])
passed = slices["passed"]
```

Here `response` is the parsed JSON from `GET /v1/compliance/organizations/{organization_id}/security_posture`.